Signing for `us-west-2` while sending a cURL request to the host `aws-external-anthropic.us-east-2.api.aws` gets the signature rejected by Claude Platform on AWS, and the error is generic, so it doesn't point to the region mismatch. A wrong service name fails the same way. Both values live in the `--aws-sigv4` option, which follows `aws:amz:<region>:<service>`; for that host it should read `aws:amz:us-east-2:aws-external-anthropic`.